Over the years, a payments-terminal company has joined several special access arrangements with Anthropic across its Claude organizations. Its ticketing-software vendor now asks it to apply for Enterprise Frontier Safeguards (EFS, in beta), and the developer in charge tries to guess from a spreadsheet whether the arrangements clash. There is a direct way to settle it. EFS can't be combined with some Anthropic access programs, so the applicant should tell the company's Anthropic account team or Anthropic support which programs its organizations use. The spreadsheet is useful as the list to send, covering each organization and its programs. One pairing needs no guessing: EFS can be combined with the Cyber Verification Program, so participation in that program does not itself conflict with EFS.